Seeing `paused_reason: {"type": "manual"}` on a scheduled deployment in Claude Managed Agents (beta) means that its cron triggers were suppressed by an explicit pause request. Work can still happen in that state. A session that started earlier keeps going, and a manual run, which creates a session on demand, is still allowed. The SDK method that puts a deployment into this state is `client.beta.deployments.pause(id)`, shown here in Python followed by a manual run:

```python
client.beta.deployments.pause(deployment.id)
client.beta.deployments.run(deployment.id)  # permitted while paused
```